The config file of a greeting-card verse generator holds two entries for the backup Claude model: a nested array for the server-side route and a bare string for the client-side route. Its PHP developer guessed that the two routes expected different formats.

They expect the same one. In the Anthropic PHP SDK, `RefusalFallbackMiddleware` (namespace `Anthropic\Lib\Middleware`) is constructed with a list of arrays that each have a `'model'` key. The beta server-side `fallbacks` argument takes that shape too.

```php
// Server-side, on $client->beta->messages->create() for claude-fable-5-2:
//   fallbacks: [['model' => 'claude-opus-4-8']],
//   betas: ['server-side-fallback-2026-07-01'],

// Client-side:
$middleware = new RefusalFallbackMiddleware([['model' => 'claude-opus-4-8']]);
```

The middleware retries refused `->beta->messages` calls on providers without server-side support, so the value under `'model'` is that provider's model ID. It does not cover `MantleClient` or `Foundry\Client`, where the retry is the developer's own code.